The interaction shape check in Claude Platform's eval health checklist compares the structure of an eval's exchanges with the structure seen in production: single-turn, long multi-turn or agentic. A mismatch hides effects in either direction. An eval made of single requests misses behavior that appears only in extended conversations or agentic settings, and an eval built from multi-turn or agentic sessions misses effects particular to single-turn use. The check accompanies the comparison of case content with production traffic.